**I'm a first-time founder reading about Launch stage exit criteria. What does Anthropic's Founder's Playbook mean by handling production workloads and running without founder bottlenecks?**

For production workloads, Anthropic's Founder's Playbook expects hardened infrastructure, security and compliance that are in order, and reliability that stands up under real production conditions. It stresses that holding up only under the conditions you tested for is not sufficient.

Running without founder bottlenecks is about the organization. Processes exist, automation is in place, and you have stopped being the person who personally handles support, triage, sprint planning or reporting. These are two of the playbook's three Launch stage exit criteria, alongside repeatable, channel-driven growth.